**Q: I'm new to Claude's Compliance API. When an org setting gets flipped, what does that look like in the activity feed?**

Settings changes come back from `GET /v1/compliance/activities` as a `ClaudeOrganizationSettingsUpdated` activity, which carries an array named `updates`. Setting-change entries in that array, such as those for Claude Science, Artifacts and Claude.ai skill sharing, share one layout. The `type` field names the setting, `previous_value` holds what it was before, and `current_value` holds what it is after the change.

```json
{
  "type": "artifact_publishing_enabled",
  "previous_value": false,
  "current_value": true
}
```

Both value fields are optional and nullable, so your parser should handle a missing field or a null. The value's data type depends on the setting: toggles use booleans, allowlists use arrays of strings, and the Claude Science package mirrors use strings.